A regional bank has swapped its navy accent for teal and adopted a new heading font. Marcus, who owns the brand, sees that projects in Claude Design still come out in the old style, and he has been fixing each one individually.

The better move is to update the design system itself, meaning the stored colors, typography, components, and layout patterns that Claude applies to new work. In standalone Claude Design at claude.ai/design, he does this:

1. Go to Claude Design organization settings.
2. Click the "Open" button next to the design system to edit.
3. Click the "Remix" button in the upper right corner.

Remix opens a chat interface on the left side of the window. There Marcus works with Claude to change the design system, for example by describing the new teal accent and heading font.